# Specification: delegation tools for a Claude Fable 5.1 coding agent

**Scope.** These requirements apply to a harness, meaning the code that runs the agent loop and executes tool calls, in which Claude Fable 5.1 acts as the lead agent on coding tasks. The lead hands pieces of work to subagents, which are separate agents that report back when they finish.

**Behavior to avoid.** The harness must not freeze the lead until every subagent it launches has finished. On coding tasks, a lead that is free to continue completes its work in less time on average than one that is held at each delegation.

**Requirement 1: the start tool.** The tool that launches a subagent returns immediately. It does not hold the call open while the subagent works.

**Requirement 2: result delivery.** Because the start call has already returned, it cannot carry the subagent's output. Once a result is ready, the harness passes it to the lead in a later `user` message.

**Requirement 3: the wait tool.** The lead also receives a second tool, distinct from the start tool, whose purpose is to wait for a result. If the lead delegates a search for every caller of a function and cannot edit until it has the list, it calls this tool.

**Acceptance check.** A harness meets this specification when all three pieces are present together: an instant return on start, results arriving in later `user` messages, and a dedicated way for the lead to wait.